**Supported Connectors and Named Systems in Claude for Manufacturing: A Comparison**

The Claude for Manufacturing plugin divides a plant's software into two classes, and its `onboarding` skill handles them differently. The first class is the four supported connectors: Microsoft 365, Oracle NetSuite, Infor M3 and Autodesk Fusion. The plugin's `.mcp.json` declares Fusion alone, and the remaining three are enabled in Claude. NetSuite and M3 are alternative ERPs, of which a plant runs one. The second class is everything else a plant might name, such as SAP, SolidWorks, Limble or a homegrown MES.

| | Supported connector | Any other system |
|---|---|---|
| In Step 1 (systems interview) | Tested on the spot | Name accepted and recorded for Step 12 |
| What Claude reports | What the connector actually returns for that account, with no standard schema assumed | That the system will run on exports for now |
| Setup steps | If not live, its row in the `known-systems.md` table, quoted word for word and never improvised | None, and no search |
| Connecting later | Steps from the table row | Step 12 reports the options; the `custom-connector` skill connects it when the plant chooses |

A supported ERP gets extra scrutiny. Claude is told to check the record types the plugin uses and to ask the scope, revision, cost-field and work-order questions in `reference/erp-scope.md`.

An unsupported system gets deliberate restraint. Step 1 does not mention `custom-connector`, and a request for "just the systems part" does not bring Step 12 forward. Connector options appear after the gaps list, or when the user asks for them by name.